Dana runs the office for a small landscaping company and has to arrange a weekend away for the owner's family. She would rather describe the trip in a chat than fill in search forms, and she wants to know whether the reservation can also be made in that chat.

The Wyndham Hotels and Resorts plugin, listed in the Claude marketplace on claude.com under the tagline "Book thousands of hotels," covers the planning part. Inside Claude, she can plan the trip, discover new destinations and compare hotels through natural conversation. The reservation itself happens elsewhere: once she has explored her options, she continues to Wyndham Hotels & Resorts and books directly there. To start, she uses the "Add to Claude" button on the plugin's marketplace listing.